**A Claude model for long agentic coding and knowledge work**

Long-running agentic coding and knowledge work are the workloads that Anthropic built Claude Opus 5.6 for. Code that already configures thinking, effort, and tool choice for Claude Opus 5.5 sends settings that the newer model also accepts, because the two models take the same options in those areas. The identifier for this model is `claude-opus-5-6`. Developers on a cloud platform should first check that platform's model ID and setup before they switch.